A graduate student debugging a simulation in Claude Code's terminal wants one hard question handled with much more effort, without changing her settings. She also wonders why a keyword sometimes lights up in rainbow colors and sometimes doesn't.

Typing `ultrathink` does this. Since Claude Code 2.1.311, `ultrathink` in the interactive terminal runs its turn at xhigh effort on Opus 5.5, Sonnet 5.5, Haiku 5.5 and Fable 5.1 through Anthropic's API. If she types it while Claude is already working, it raises the effort for the rest of that turn. The same release changed the `ultrathink` rainbow to appear only where the keyword can raise effort; it does not appear when the word is quoted or is part of a file path.